**Decision guide: API or console for administering Claude Platform on AWS**

Administration on Claude Platform on AWS can happen through the Admin API, the AWS Console or the Claude Console. Which options exist depends on the task.

**Creating, updating or archiving a workspace.** Three paths are open. Automation can call the workspace routes under `/v1/organizations/workspaces`, authorized by IAM actions such as `CreateWorkspace`, `UpdateWorkspace` and `ArchiveWorkspace`. A person can work in the AWS Console. The Claude Console is the third option, provided that the person has the Admin role.

**Registering an encryption key.** The external key routes under `/v1/organizations/external_keys` are available, and `POST` on that path needs `RegisterKey`. For manual work, keys can be registered and attached in the Claude Console.

**Managing telemetry destinations.** The routes under `/v1/organizations/telemetry_destinations` are part of the Admin API that this platform offers.

**Reading usage or cost.** The Usage and Cost Analytics API routes are available at `/v1/organizations/analytics/usage` and `/v1/organizations/analytics/cost`.

**Any other Admin API route.** Leave it out of the automation plan. Workspaces, external keys, telemetry destinations and Usage and Cost Analytics make up the complete set of Admin API routes on Claude Platform on AWS.

The same rule reaches beyond administration. A public Claude API route works on this platform only when it is mapped to an IAM action in the `aws-external-anthropic` namespace. Requests to unmapped routes are denied by the gateway, so confirm that each route has an action before porting a script.